# When a message thread should be abandoned rather than continued

Message threads, a beta feature of the Claude Messages API (header `message-threads-2026-08-12`), keep a conversation on the server. A create request sends everything once, and each continue request adds only new messages. Because a continue request cannot delete anything, two stop reasons call for a fresh thread.

The first is `stop_reason: "refusal"`. The refused turn may already be stored, so continuing could build on it. The remedy is a new create request in which the turn that caused the refusal is omitted or reworded. The SDK thread helper handles this case: it discards the refused turn, and its next turn opens a new thread.

One exception applies. If the refused response includes a `compaction` block, what was refused was the conversation summary. The API stored nothing, so the procedure above is not the one to follow.

The second is output that fails to match your schema, which is rare. On models later than Claude 5.5, such a response can end with `schema_enforcement_failed`. If a stream has already delivered part of a strict tool call, it can end with an `error` event instead. Do not execute the tool calls in that response, and do not continue the thread, even when the API stored the response. A dropped stream that used a strict tool or a JSON output format gets the same treatment.

Recovery from a schema mismatch is a create request that excludes the bad response and finishes with your last message. Here the SDK thread helper does less for you: it can retain the response. When the helper's params end with that `assistant` message, delete it from `messages` before creating the new thread.